**Checklist: before sending an `ant` debug log to a teammate**

A Messages API call made with `ant`, Anthropic's command-line tool for the Claude API, is failing, and a colleague has asked to see it. Work through these items first.

1. **Reduce the failure to one command.** A minimal request names a model, a token limit and a message:

   ```sh
   ant messages create --model claude-opus-5-6 --max-tokens 1024 --message '{role: user, content: "Hello"}'
   ```

2. **State which host the call reached.** The global `--base-url` flag overrides the API host, and so does the `ANTHROPIC_BASE_URL` environment variable. Mention either one if it was in use.

3. **Try the error flags first.** `--format-error` and `--transform-error` behave like `--format` (output format) and `--transform` (a GJSON path that picks fields), but they act on error responses. Adding `--format-error yaml` to the command may show enough. If a path given to `--transform-error` selects a string, `-r` removes its quotes in `ant` 2.7.0 or later.

4. **Capture the HTTP exchange if it is still needed.** `--debug` writes requests and responses to stderr, so redirect that stream:

   ```sh
   ant messages create --model claude-opus-5-6 --max-tokens 1024 \
     --message '{role: user, content: "Hello"}' --debug 2> debug.log
   ```

5. **Read `debug.log` before sharing it.** Redaction covers only a fixed list of request headers: `Authorization`, `X-Api-Key`, `Cookie` and a few others. Everything else appears in full:
   - request and response bodies, which can hold prompts, uploaded files or vault secrets
   - response headers
   - other request headers, such as a token placed in `ANTHROPIC_CUSTOM_HEADERS`

6. **Delete any such values from the file**, then send it.